**Decision guide: when should a financial AI agent hand off to a person?**

Financial agents often make choices that immediately affect customer accounts, market positions, or regulatory standing, unlike industries where a decision can be reviewed afterward. That is the premise of the real-time risk guidance in Anthropic's October 30, 2025 article "Building AI agents for financial services," which calls for fail-safe architectures: the agent may move fast, but never outside predefined risk parameters protecting customers and the institution. The situations below map to the article's advice.

**Does risk or regulation call for a person's approval?** Identify such actions and require human-in-the-loop authorization, meaning a person authorizes them.

**Is the action high-risk?** Consider how the system, whether agentic or not, can fail in a known safe state.

**Is the financial situation complex or ambiguous?** A clear escalation pathway should exist for it.

**Do the client's circumstances argue against the recommendation?** The advisor needs an override capability to reject what the AI recommended.

**Must a professional check or explain the output?** The agent's reasoning should be transparent enough for financial professionals to validate it and explain it to clients.

**Do efficiency and customer protection pull in different directions?** The article's fail-safe defaults give priority to protecting the customer.

**Does the customer need a human?** Provide a straightforward pathway to a human specialist. The article also advises telling customers plainly whether they are interacting with an AI agent or a person and explaining what the agent can and cannot do, since that clarity builds confidence and encourages broader adoption of AI-assisted services.